A call center for an appliance maker is switching internet providers on Friday. The developer added the new provider's block, read it back successfully from the new connection seconds later, and wants to cut over right away.

That test proves little. The Claude Admin API's IP allowlist endpoints (beta, header `admin-ip-allowlist-2026-10-22`) follow a change within seconds, while other traffic can take up to 15 minutes, and some Claude Enterprise connections take longer. The safe order keeps both ranges listed until the move ends:

1. Add the new range and leave the old one in place.
2. Wait about 15 minutes, then confirm that the actual apps and traffic being moved work from the new range.
3. Move the traffic.
4. Remove the old range, sending that request from an address that stays on the list.